**Data storage in Claude Desktop connected to Claude for Government**

Claude Desktop, when it is connected to Claude for Government, stores conversations, projects, and files on each user's own device. One consequence is that projects aren't shared between people. This is one of the changes that users meet when their agency moves from Claude for Government Web, the retired web app, and it affects any team that relied on a shared project there.